Priya, a 34-year-old accountant, is told by the Claude mobile app that she doesn't meet the minimum age of 18. She begins drafting a message to Anthropic asking them to fix the birthdate on their end.

That request won't resolve it. Anthropic does not have access to her app store account information and cannot change it. The Claude mobile app shows the minimum age message when the device's app store (App Store or Play Store) has identified the user as under 18, and that identification rests on account information held outside Anthropic. Priya's age information is managed through her Google account or Apple Account. Because Anthropic cannot correct the age that the store reports, she needs to contact the appropriate support team for her device.